Dmitri's report on Claude artifact usage has empty columns for team and person. He copied the field names from a sample response of the Claude API's Get Artifact Activity endpoint (`GET /v1/organizations/analytics/artifacts`), but his own results lack them.

Those row fields, `product`, `rbac_group_id`, `rbac_group_name` and `user_id`, are optional. The fields `product`, `rbac_group_id` and `user_id` each appear only when the request groups by that dimension through `group_by[]`. The group's display name, `rbac_group_name`, comes alongside `rbac_group_id` when name resolution is available, and it is null for a deleted or unresolvable group.

```bash
curl -G https://api.anthropic.com/v1/organizations/analytics/artifacts \
    -H "Authorization: Bearer $ANTHROPIC_API_KEY" \
    -d 'date=2026-09-01' \
    -d 'group_by[]=rbac_group_id' \
    -d 'group_by[]=user_id'
```

The key needs the `read:analytics` scope. Grouped results paginate via `next_page`. A user counts toward every RBAC group they held at any point that UTC day, so group rows can overlap.